**How to read a Claude API agent's code for latency clues**

Reading the code costs nothing in API spend, and it answers questions that no log can. It is the middle one of three evidence sources ordered from cheapest: timing logs come first, the code second (both unbilled), and a timed baseline run last, because that run is billed and needs approval before it starts.

Open the code that builds requests and the agent loop, the part that calls the model repeatedly until a task is finished. Then work through these steps.

1. **List what each call sends.** Note whether it is cached. A long prompt read again on every call is a candidate for prompt caching, with static content placed first.
2. **Count the calls per task.** Many model calls in one loop is a workload shape with its own remedies, such as prefetching what the application already knows.
3. **Look between the calls.** Slow tools add time there.
4. **Check what the model writes.** Count thinking as part of it, along with the visible reply.
5. **Find out what the user sees meanwhile.**

Finish by naming the largest contributor to the wait and the evidence for it.

Be careful with how the findings are sized. Code reading is not timing, and figures in seconds come only from timing. A finding such as "the loop makes many calls that could be merged" gets a label of largest, medium or small. Writing a number of seconds beside it would make a guess look like a measured result. Seconds can be added once existing logs or an approved timed run supply them.